Homebrewers ask a beer-making assistant everything from "what is a hydrometer" to why a batch stalled on day four. To guess which questions deserve reasoning, its Java backend counts words and looks for terms like "why", and the guess is often wrong.

Adaptive thinking on the Claude API hands that decision to the model: Claude chooses dynamically whether to think and for how long. It is the recommended mode for Claude 4.6+ models, which covers Fable / Mythos 5/5.1/5.2, Opus 4.6+ and Sonnet 4.6+.

In the Java SDK, the request builder has a `.thinking(ThinkingConfigAdaptive)` overload, so the config object goes in directly and nothing has to be wrapped in a union type by hand:

```java
import com.anthropic.models.messages.MessageCreateParams;
import com.anthropic.models.messages.ThinkingConfigAdaptive;

MessageCreateParams params = MessageCreateParams.builder()
    .model("claude-opus-5-6")
    .maxTokens(16000L)
    .thinking(ThinkingConfigAdaptive.builder().build())
    .addUserMessage("Why did my fermentation stall on day four?")
    .build();
```

Every question can now use this one request shape.